**New to Python. How do I get my Claude API key into a script without typing it into the code?**

Use a `.env` file with the python-dotenv package. Create `.env` in your project directory and put the key in it:

```
ANTHROPIC_API_KEY=your-api-key-here
```

Add `.env` to your source control ignore file (`.gitignore` for git) so the key isn't published by accident. Then install the package:

```
pip install python-dotenv
```

Load the key in your Python script:

```python
from dotenv import load_dotenv

import os

load_dotenv()
my_api_key = os.getenv("ANTHROPIC_API_KEY")
```

The variable `my_api_key` now holds your Claude API key. This setup is for storing the key locally. When you deploy to a cloud environment, encrypted secret storage is preferred over dotenv files.